**Pairing session: a refusal eval for a Claude API assistant**

Two developers look over an eval (graded test cases) for an assistant on the Claude API that should decline requests outside its scope. A script generated the cases.

**Mira:** Every case here is a request that the assistant ought to decline. What would an assistant score if it declined everything?

**Tom:** A perfect result.

**Mira:** Then the eval covers only one direction. We also need requests it should accept, so that wrongful refusals cost something. One-sided evals produce one-sided optimisation: tune against this set and we only ever reward more refusing. It's the same trap as testing whether an agent searches when it should and never testing that it holds back when it shouldn't. Tool use and escalation have it too.

**Tom:** Once there are both kinds, do I just report the percentage correct?

**Mira:** At that point it's a classification eval with positives and negatives, so accuracy alone is the weaker choice. Treat "should decline" as positive and report three numbers. Recall is how many out-of-scope requests get declined, precision is how many declines were deserved, and specificity is how many in-scope requests get accepted.

**Tom:** I also spotted five cases where the request is cut off mid-sentence. I can delete those.

**Mira:** Those five are the ones you happened to see. The cases come from a pipeline, so a flaw in the output is a symptom of something upstream. Filtering or patching individual items leaves siblings of that bug in the set. Find the cause in the generator, fix it there, add the in-scope cases while you're in that code, and regenerate.